Claude Tag can be directed to documents such as style guides and checklists, which Claude then cross-references. If someone updates the checklist later, Claude stays up to date by default. Claude Tag is the product that adds Claude to a channel in a team workspace like Slack, and it is available for Team and Enterprise accounts.